Compensation data is sensitive, and users analyzing it are told to keep it confidential. That advice, headed "Keep data confidential", comes with the skill's own statement that results stay in the user's conversation. It is the third and last tip in `/comp-analysis`, the compensation analysis skill of the HR plugin in Anthropic's anthropics/knowledge-work-plugins repository on GitHub.